**The reminder is still rendering after a paused turn resumes**

Seeing a one-turn instruction still rendered when a paused assistant turn continues is expected on the Claude Messages API. Resuming after `pause_turn` adds assistant content but no user message, and a server-side tool loop is the same in that respect. Since only a later user message ends the instruction's rendering, it stays in view throughout the continuation. The value's name describes the trigger: `clear_at: "next_user_message"`, which marks a turn-scoped system message and requires the beta header `mid-conversation-system-clear-at-2026-08-21`.